The claude.com listing for "Engineers, agents, and Black Friday: what Shopify learned at peak," a webinar dated December 3, 2026, describes how Shopify prepared for Black Friday. By its account, Shopify's engineers spent nine months getting the platform ready. They had help from their own agents, which the listing credits with two jobs: reviewing deploys and suggesting load tests.